A company builds a Claude Desktop extension that looks up orders in an internal database, and it doesn't want members installing any other extension. On a Team or Enterprise plan, three actions achieve this. First the extension is uploaded to the organization, next it is put on the list of allowed extensions, and last that list is switched on. Each member then gets the order-lookup extension from the directory. The setup pairs the Upload control with the desktop extension allowlist.